`EnterWorktree`, the Claude Code tool that creates or switches into git worktrees, is restricted once the session is already in a worktree. From within a worktree session, only the `path` form is available, which switches into an existing worktree rather than creating one. The target must also be under `.claude/worktrees/` of the session's repository. A subagent with a pinned working directory, such as one configured with `isolation: worktree`, has the same two limits.